**Worked example: assembling three years of balance sheet**

Suppose an analyst must fill a template with three fiscal years, called Year 1, Year 2 and Year 3, for a public company, following the SEC filings reference of the 3-statement-model skill in the model-builder plugin of anthropics/financial-services. That reference asks for a minimum of 3 years of income statement, cash flow statement and balance sheet.

The analyst starts on SEC EDGAR, substituting the ticker into the pattern:

```
https://www.sec.gov/cgi-bin/browse-edgar?action=getcompany&CIK=[TICKER]&type=10-K
```

The Year 3 10-K covers Years 1 to 3 for the income statement and cash flows, but only Years 2 and 3 for the balance sheet. The Year 1 balance sheet therefore comes from the Year 2 10-K. Had the template needed quarters, the same URL with `type=10-Q` would find the 10-Qs.

For each year, the balance sheet rows are filled by the reference's mapping. On the asset side, Cash and cash equivalents goes to Cash, Accounts receivable, net to AR, Inventories to Inventory, Property, plant and equipment, net to PP&E (Net), and Total assets to Total Assets. Among liabilities, Accounts payable becomes AP, Short-term debt or Current portion of LT debt becomes Current Debt, and Long-term debt becomes LT Debt. Retained earnings fills Retained Earnings and Total stockholders' equity fills Total Equity.

Last come the tie-outs, meaning checks that two statements agree. For Year 1, Year 2 and Year 3 separately, the analyst confirms that balance sheet Cash equals the Ending Cash on the cash flow statement, and that Net Income on the income statement equals the cash flow statement's starting Net Income.